`claude-haiku-4-5@20251001` and `claude-haiku-4-5-20251001` both identify Claude Haiku 4.5 on Claude Models on Google Cloud, but each belongs to a different offering.

```
Google managed:     claude-haiku-4-5@20251001
Anthropic managed:  claude-haiku-4-5-20251001
```

The Google managed ID joins the date with an @. The Anthropic managed ID joins it with a hyphen and is identical to the dated ID on the Claude API.